**Removing tenant-wide write access from the remote Microsoft 365 connector**

Taking tenant-wide write access away from remote Microsoft 365 connector users in Claude Desktop on 3P is done one scope at a time. In the Microsoft Entra admin center's **Enterprise applications** view, an administrator clears the application type filter and opens **M365 MCP Server for Claude**. A tenant that permits user consent also needs assignment required on this app, which leaves approval to administrators only. Each Microsoft Graph write scope is selected, then **…**, then **Revoke permission**, with a confirmation. These steps happen under **Permissions**, on the list of tenant-wide approvals called **Admin consent**.